**`claude mcp add-json` and `mcpServers` blocks**

`claude mcp add-json` adds an MCP (Model Context Protocol) server to Claude Code from JSON. It takes a server name and the object found inside an `mcpServers` block, not the wrapper itself. Blocks written for another client, such as Claude Desktop, use the wrapper key and entry shape that Claude Code reads. This block:

```json
{"mcpServers":{"example":{"command":"npx","args":["-y","<MCP_SERVER_PACKAGE>"]}}}
```

converts to:

```bash
claude mcp add-json example '{"command":"npx","args":["-y","<MCP_SERVER_PACKAGE>"]}'
```

Two cases need repair first: a `url` entry lacking `type`, and a key with characters other than letters, numbers, hyphens, and underscores.